**Q: What surprised Brex most about Claude Code, apart from writing code?**

Anthropic's October 2025 article on Brex says perhaps the most significant unexpected benefit was Claude Code's role as an organizational knowledge repository. Brex has a complex monorepo, a single shared code repository, that uses Kotlin and Bazel, and understanding how its different systems connect had always been challenging. Claude Code, Anthropic's agentic coding solution, came to serve as an "oracle" that answers questions about codebase functionality. Content designer Andy Reed said design meetings traditionally discussed how something should work although "nobody really understands how the sausage was made," and added: "Now I've got the oracle sitting on my other monitor."